Coming from years of Rails work, Dana has declared her first Model Context Protocol (MCP) tool's name and arguments. She is now unsure where the logic goes, and whether the arguments arrive as one hash that she must unpack.

In the Ruby MCP SDK (1.6.0 or higher, Ruby 3.4 or higher), a tool subclasses `MCP::Tool` and implements a class method named `call`, defined inside `class << self`. The properties from the tool's `input_schema` arrive as keyword arguments, followed by `server_context: nil`:

```ruby
class << self
  def call(state:, server_context: nil)
    state_code = state.upcase
    # fetch data and return an MCP::Tool::Response
  end
end
```

That signature comes from the weather tutorial's `get_alerts` tool, whose schema has the single property `state`. Its sibling `get_forecast` takes `latitude` and `longitude`, so its signature is `def call(latitude:, longitude:, server_context: nil)`. Dana names her keywords after her own schema's properties.